Add Project Tag Value is a beta Claude API endpoint that adds a value to a tag key's list. It is a POST request to the `/values` path of the key named by `{project_tag_key_id}`. When the value is already on the list, the endpoint returns it unchanged. An existing value that is archived stays archived, so callers should check `archived_at` in the response. The endpoint is part of the Apps section of the organization reference.

```
POST /v1/organizations/apps/project_tag_keys/{project_tag_key_id}/values
```